**I'm not an admin in our Console org. Can I still get a token to read a Safety Case's messages?** If someone else has to do it, what are their options?

You need the admin role in your Claude Console organization. On Claude Platform, reading flagged messages through the beta Safety Cases API uses an access token with the `flagged_messages:read` scope, and an admin can get it in two ways. CLI sign-in suits a person working on their own computer. Workload Identity Federation suits a workload, through a federation rule created in the Claude Console.

Whoever gets the token should know its reach. It covers every workspace in its organization, even when it was obtained for a single workspace.